# How to look up a credential vault with the Anthropic Terraform provider

This guide uses the `anthropic_beta_vault` data source to read a Claude Managed Agents vault, the object in which credentials are kept for agents to use during sessions. The data source ships in the Anthropic Terraform provider, which is public beta, pre-release software.

**1. Install the provider.** Use `source = "anthropics/anthropic"` in the configuration and run `terraform init`. That is the only official address. A provider runs with access to your Anthropic credentials, so one installed from any other address could read them.

**2. Identify the vault.** Pass the vault's unique identifier as `vault_id`, a String and the only argument that the data source requires.

```terraform
variable "vault_id" {
  type = string
}

data "anthropic_beta_vault" "example" {
  vault_id = var.vault_id
}
```

**3. Decide whether to set `betas`.** The example leaves it out because `betas`, a List of String, is optional. Any values placed in it are added to the `anthropic-beta` header. That header always includes `managed-agents-2026-04-01`, and it also carries the values from the provider's own `betas`.

**4. Read the descriptive attributes.** The vault's human-readable name is in `display_name` (String), its arbitrary key-value metadata is in `metadata` (Map of String), and its unique identifier is in `id` (String). All three are read-only.

```terraform
output "vault_name" {
  value = data.anthropic_beta_vault.example.display_name
}

output "vault_metadata" {
  value = data.anthropic_beta_vault.example.metadata
}
```